Once an application returns a tool result to Claude, the reasoning that preceded the call and the result itself go into the cache together. This is how prompt caching treats thinking blocks in a Claude API tool loop: each block is cached with the tool results following it. Keeping those cache hits depends on a steady configuration, since a turn runs with one thinking setting. Altering `thinking` between a call and its result raises no error, yet cached messages miss and that request is served with thinking off.